**Q: `/chrome` stopped being available in Claude Code on my work account, and the browser tools are gone too. Did I break something?**

Possibly nothing on your side. Claude Code 2.1.260, released September 3, 2026, changed Claude in Chrome to follow your organization's Claude in Chrome admin setting. When an admin turns that setting off, three things are unavailable in Claude Code: the `--chrome` flag, the `/chrome` command and the browser tools.

Since the flag is covered along with the slash command, launching with `--chrome` is not a way around it. Ask your organization's admin whether Claude in Chrome has been turned off, because that admin setting is what Claude Code 2.1.260 began following.